A developer writing an InvokeModel or Converse call on Amazon Bedrock has to name Claude Opus 4.6 in Bedrock's own style. The ID begins with `global.anthropic.`, continues with the familiar `claude-opus-4-6`, and ends with `-v1`. Both APIs belong to the `bedrock-runtime` endpoint, which is where Bedrock offers this model. Written out in full, the identifier is `global.anthropic.claude-opus-4-6-v1`.